**Q: Does EFS on Google Cloud work with batch prediction? What about regional endpoints?**

Batch prediction isn't covered. Enterprise Frontier Safeguards (EFS), in beta on Claude models on Google Cloud (Google managed), leaves it out, so don't plan on EFS coverage for batch prediction jobs you run for your end customers.

For a regional endpoint, ask your Anthropic account team first. The standard platform setup defines three endpoint groups: `us` for the US multi-region endpoints, `eu` for the EU multi-region endpoints, and `global` for Global. Other EFS limits apply as well, and Google publishes the list of models that EFS covers.